Field sales rep Marguerite got a note from IT saying that company mail and documents can now be linked to Claude. She spends most days between customer visits and wants to ask about her inbox from her phone.

The feature is Claude's Microsoft 365 connector, and with admin setup finished, her part takes three steps:

1. Find Microsoft 365 in the list and click "Add."
2. Choose "Work or school account," if asked.
3. Sign in with that account when prompted.

The account to use is the one her company issued, which is tied to its Microsoft Entra tenant. After Microsoft 365 is connected to her Claude account, she can also use it on Claude for iOS and Claude for Android, which covers her time on the road.